An image build for a travel-itinerary agent halts at a one-line file check. The developer borrowed the Dockerfile lines from a colleague who uses Alpine, but her own base is Ubuntu.

The check is doing its job. In a custom sandbox image for workers on a self-hosted Claude Managed Agents server, `TERMINFO` must name the directory that holds `d/dumb`, the terminal description that the worker's `bash` reads. The `RUN test` line stops the build if that file is missing.

On Alpine with `bash` installed, the directory is `/etc/terminfo`. On another base, such as Debian or Ubuntu, it is `/lib/terminfo` or `/usr/share/terminfo`, whichever holds `d/dumb`. Write the same directory in both places, before any `USER` line. If the file is under `/usr/share/terminfo`, the two lines become:

```dockerfile
ENV INPUTRC=/etc/inputrc TERMINFO=/usr/share/terminfo HISTFILE=/dev/null
RUN test -r /usr/share/terminfo/d/dumb
```